**The 5GB output limit on Claude Code background tasks**

The 5GB output limit applies to background tasks in Claude Code, meaning Bash commands that run asynchronously while you keep working. A background task writes its output to a file that Claude can read. Once a task's output exceeds 5GB, Claude Code terminates the task automatically. It also leaves a note in stderr, the standard error stream, explaining why the task was ended.